**Q: Which fast mode agents need attention before an upgrade of self-hosted Claude Managed Agents from 0.16.0 or earlier? I figure we'd see errors if something were unsupported.**

You wouldn't see one from the agents that already exist. Two groups must be updated to meet the requirements for fast mode:

* agents that use fast mode with Claude Opus 4.8
* agents that use fast mode with any model on Amazon Bedrock, Microsoft Foundry, or a `bedrock-invoke` model gateway

Left as they are, those agents run at standard speed on 0.20.0 with no error. You also can't save such an agent, or override a session's model with fast mode.